The Claude Cowork side panel in Claude in Chrome, Anthropic's browser extension, reached different plans at different times. When Anthropic announced it on August 12, 2026, people on Max and Team plans could use it that same day. For Pro users, it was rolling out over the weeks that followed the announcement.